**Sign out *N* other sessions** is the button below the list on the **Sessions** tab of the Claude for Government web portal, and it ends every session except the one in use. For a single session, each row has its own **Sign out** control. Neither option affects the current session. There is no confirmation prompt, so revocation happens as soon as the button is selected.